Paralegals using an estate planning app grumble that some summaries of trusts are "off," but nobody has written down which ones or why. The app's developer hopes eventually to train Claude on the firm's documents and isn't sure what to do first.

Fine-tuning, the technique of training Claude on a custom dataset, begins with identifying errors. The developer collects actual instances where Claude's summaries are inadequate. Examples of what to look for include:

- missing critical legal details, such as a successor trustee left out
- misunderstanding context
- using inappropriate legal terminology

A practical move is to have paralegals flag each weak summary and save it with the trust document it came from. Those cases feed the next step, a dataset of original documents alongside corrected summaries. The training itself is currently available only through Amazon Bedrock.